**What happens to audio and other unsupported MCP results (TypeScript)**

Audio from a Model Context Protocol (MCP) tool is an example of content that MCP's TypeScript client tutorial cannot pass to Claude through the Messages API. Silently removing such a block would hide from the model that the tool returned something, so the client (TypeScript MCP SDK 2.0.0 or higher) substitutes a text block naming the block's type. Any block that is not text, a supported image or a text resource gets the same treatment in `toolResultContent`:

```typescript
content.push({
  type: "text",
  text: `[unsupported result type: ${block.type}]`,
});
```